A finance analyst at a software company is drafting next year's tooling budget. Engineering wants Claude to watch their repositories for vulnerabilities, so she added one row for a flat subscription fee and another for scans, then asked whether anything was missing.

For Claude Security, available in beta on Claude Enterprise plans, the first row can go. It is charged at direct token cost only, and there is no additional platform fee.

The second row needs to be wider than scans. Billed usage also covers the other work Claude Security does in a project: writing a threat model (the project's record of how code is deployed, who can reach it, and which risks are accepted), the project chat, and checking fixes. A team that discusses findings in the chat and lands fixes that get re-checked generates usage beyond the scans themselves.